An esports league keeps its setup in small config files and feeds them to command-line tools through standard input. Its developer plans to do the same for the agent that reads match-dispute tickets from an MCP server.

For one kind of credential, that habit is risky. A `wag` credential belongs to workload authorization grants, the Claude Managed Agents feature (a request-only beta on the Claude API) that lets an agent call an OAuth-protected MCP server as itself. Some releases of the `ant` CLI drop `scope`, the requested OAuth scopes, without any message when `auth` arrives through standard input. The `--auth` flag avoids this:

```bash
ant beta:vaults:credentials create \
  --vault-id vlt_011CZkZDLs7fYzm1hXNPeRjv \
  --display-name Tickets \
  --auth '{type: wag, mcp_server_url: "https://mcp.example.com/mcp", scope: "tickets:read"}'
```

A lost `scope` matters: the authorization server then applies its default scope or refuses the request, and fixing the field requires replacing the credential.